A platform engineer exposes only the `/v1/messages` route on the company's LLM gateway, then rolls out the Claude for M365 Office add-ins to a pilot group. Nobody gets past sign-in, even though the URL field holds the correct base URL.

The deployment uses this setting:

```
gateway_api_format: anthropic
```

With that format, the gateway must also answer the model-list call:

```
GET /v1/models
```

If that call fails, sign-in stops with an error. The engineer configures the gateway to answer `GET /v1/models` as well. The response needs to list Claude models that the token can call. When the list has no Claude models, or the add-in's test requests to the listed models fail, sign-in on a gateway usually stops at an "Enter model name" screen.